# Reading null values in organization setting changes from the Compliance API

The Compliance API activity feed, served at `GET /v1/compliance/activities`, reports changes to a Claude organization's settings as `ClaudeOrganizationSettingsUpdated` activities. Such an activity has an `updates` array with one entry for each setting that changed. An entry names its setting in `type` and can carry `current_value`, the state just after the change, and `previous_value`, the state just before it. Both values are optional and nullable, and the meaning of null depends on the setting. Three entries show the range.

**`computer_access_enabled`.** This entry tracks the "Computer access" setting. The setting decides whether members whose role allows it may let Claude reach the files, apps, and browser on their own computer from scheduled tasks, Claude on the web, or Claude for iOS and Android. A null `current_value` says that the saved value was cleared, so the organization's default is back in force. A null `previous_value` says that nothing had been saved, so the default applied before the change.

**`claude_data_live_sharing_enabled`.** Claude Data live sharing lets a member show the viewers of an artifact results drawn from that member's own connection. When `previous_value` is null, the organization had not set this option and its default was in effect.

**`claude_data_certified_queries_plugin_id`.** Unlike the two boolean entries above, this one holds strings: the tagged ID of the plugin that contains the organization's Claude Data certified queries. It is recorded when that plugin is chosen, changed or cleared. Null in `current_value` means the choice was cleared. Null in `previous_value` has two possible readings: either no plugin had been chosen, or its ID had not been recorded.

For the two boolean settings, the null cases described here point to a default, so a report should not print them as "off".